Someone who wants to know how their organization uses Claude does not have to work through dashboard tabs or export data first. On the Enterprise plan, they can write the question in ordinary words, for example "What's our seat utilization rate?", and get back a chart and a brief description of the findings. Claude picks the appropriate query and runs it on the organization's own data. The feature that does this is called analytics chat.